A graduate student has written a small Windows program meant to join Zoom meetings. It compiles and runs, yet the functions that should be called when something happens stay silent. He is new to the toolkit and does not know where to look first.

The zoom-meeting-sdk-windows skill, in the Zoom plugin of Anthropic's knowledge-work-plugins repository, points to the Windows message loop as the number one reason callbacks don't fire in the Zoom Meeting SDK for Windows. Callbacks are the functions that the SDK calls on events. The fix is covered in `troubleshooting/windows-message-loop.md`.

For newcomers, the skill recommends this order:

1. SDK Architecture Pattern (`concepts/sdk-architecture-pattern.md`), the universal pattern behind all 35+ features.
2. Authentication Pattern (`examples/authentication-pattern.md`), to get a working bot joining meetings.
3. Windows Message Loop, to fix callbacks that don't fire.